**If we uninstall the Claude app from Slack, what happens to the conversations? Do they vanish from Slack too?**

There are two copies to think about, and they follow different rules. For Claude Tag (in beta on Team and Enterprise plans), disconnecting the integration or uninstalling the app triggers automatic deletion on Claude's side: the conversations are removed from Claude within 30 days. The messages that sit in Slack are a separate matter. They're governed by whatever Slack retention policies your organization has in place, so the 30-day window describes deletion from Claude, while your Slack settings decide how long those conversations stay in Slack.